Diego maintains a script at a veterinary clinic chain that looks up one stored note about appointment handling. A colleague plans to rename the note, and Diego worries the script will stop finding it.

The note is managed by `anthropic_beta_memory`, the Anthropic Terraform provider's resource for a text document at a path inside a memory store. Besides its `path`, each memory has a read-only `id`, its unique identifier, which begins with `mem_...`. That ID stays the same when the path changes. It is also the value passed to retrieve, update or delete the memory. If Diego's script refers to the note by its `id`, a rename from `/runbooks/flaky-jobs.md` to some other path leaves his reference valid, because the identifier does not follow the path.